"It's our own tool, so it can always run in the background" is the rule in a satellite-imagery agent on `claude-fable-5-2`. Its `stitch_tiles` tool is custom and slow, and the application normally answers it with a `tool_result` that has `status: "running"`, then sends the outcome later.

That pattern is async tools on the Messages API, and the rule misses two exceptions that apply even to custom tools.

The first concerns who made the call. With programmatic tool calling, code that Claude wrote can call `stitch_tiles`, and a call made by Claude's code can't be async.

The second concerns the request's `tools`. If the application removes `stitch_tiles` partway through a conversation, a call to it can't be async, because the request no longer defines the tool.

Before sending a running result, the agent should confirm that Claude called the tool directly and that the definition is still in `tools`.